Manual controls fill a gap in claude.ai Security posture, the page that compares Claude settings with Anthropic's recommended security controls. They exist for settings that Anthropic cannot read, for example a setting that lives in another vendor's console. An automatic check is not what decides such a control; a person determines its result. One control of this kind has the identifier `oauth_conditional_access`.